Joel Hron is the CTO of Thomson Reuters. He arrived at the company four years before Anthropic's July 2026 article about it, when Thomson Reuters acquired his startup. Hron and his team apply a concrete bar when deciding which large language models (LLMs) should power the company's products: they ask whether a new model's work can withstand the level of professional review that lawyers apply before relying on it.